**Claude misses the error near the end of a long failing build. Can it look deeper?**

*The real error is about 80,000 characters in, and Claude Code's excerpt never reaches it.*

For a failed Bash command with long output, Claude gets a head-and-tail excerpt of roughly 10,000 characters. That excerpt is cut from the first `BASH_MAX_OUTPUT_LENGTH` characters of the output, which is 30,000 by default, so text at character 80,000 falls outside it. Raise the environment variable, up to 150,000:

```bash
export BASH_MAX_OUTPUT_LENGTH=90000
```

This lets Claude see further into the output. It works only outside cloud sessions, and the `bashOutputMaxChars` setting overrides the variable if you've set both.